**Before I block out time for the AI-native SDLC playbook, what do I need in place to actually run the plays?**

You need three things in general. To run the plays in the Claude Academy course "The AI-native SDLC playbook", you should be comfortable working in Claude Code day to day, and you should have both a Git repository and a CI (continuous integration) pipeline that you are allowed to change. Permission to modify them is part of the requirement.

Individual plays differ beyond that. Each one names its own prerequisites under the heading "Getting started", so check there before you begin a play. Several plays list no prerequisites at all. SDLC in the course title means software development lifecycle.